A managing director will be signing off on a peer valuation workbook and wants to know in advance what she will find on opening it, including where the numbers are explained.

The `/comps` command in Anthropic's anthropics/financial-services repository builds a comparable company analysis and tells Claude to generate an Excel file with five parts. A header block gives the analysis title, the companies, the date and the units. An Operating Statistics & Financial Metrics section holds the business figures, and a Valuation Multiples section holds the pricing ratios. Each metric gets a statistical summary. A notes section documents sources and methodology, which is where she would check where the data came from and how it was handled.